**Commercial Terms of Service, Consumer Terms, and Claude Code data**

Anthropic's Commercial Terms of Service (anthropic.com/legal/commercial-terms) give the full details of Claude Code data handling for Team, Enterprise, and API users. Anthropic's Consumer Terms (anthropic.com/legal/consumer-terms) fill that role for users on the Free, Pro, Max, and Ultra plans. Whichever of the two applies to an account, it is read together with Anthropic's Privacy Policy at anthropic.com/legal/privacy.